An IT helpdesk agent built on the Claude API writes a note, calls a log search tool, receives the result, and writes two more paragraphs before it refuses. A second model finishes the job. The developer notices that the second model had the note available but not the two paragraphs.

This matches the rule for Resumable Messages, a beta feature enabled with the header `resumption-2026-10-08`. A model that takes over a refused turn sees text from the refused output only if a tool result comes after that text. The note precedes the log search result, so it is visible. The two paragraphs have no tool result after them, so they are hidden from the new model.

The new model starts that hidden text again after the `fallback` block, the content block that marks the handover between models.